**Q: I've got two Claude Code sessions open and I just want one to tell the other what it found. Do I need to set up an agent team for that?**

Probably not. Cross-session messaging covers that case: it lets Claude pass findings between separate Claude Code sessions that you run yourself, and no team is formed. It is one of two lighter options to check before building a team. The second is subagents, which work within a single session. Agent teams, an experimental feature that is disabled by default, are the heavier setup, with a lead session that assigns tasks to teammates and synthesizes their results. See whether messaging or subagents do the job first.